The entry `{ "source": "github", "repo": "acme-corp/*" }` is an owner wildcard: listed under `strictKnownMarketplaces`, the managed allowlist of plugin marketplace sources in Claude Code, it allows any marketplace repository in the `acme-corp` GitHub organization. An administrator places it in `managed-settings.json`, since the key is read from managed settings only. Owner wildcards need Claude Code v2.1.223 or later.

```json
{
  "strictKnownMarketplaces": [
    { "source": "github", "repo": "acme-corp/*" }
  ]
}
```